The best time to post on social platforms is something Claude can learn from a user's own engagement data, and reach and engagement analytics are available for it to read back. Posts themselves can be drafted, scheduled and published by Claude. For recurring output, automation workflows that Claude builds and runs go on producing content on a schedule. The Orshot connector in the Claude marketplace supplies these features.